**Cowork EDR beta: which platforms and plans?**

The beta covers local Claude Cowork sessions in Claude Desktop, on two operating systems: macOS and Windows. It applies on Team and Enterprise plans, and also when access is through Amazon Bedrock, Google Cloud, or Microsoft Foundry. EDR stands for endpoint detection and response, and the beta lets admins run their EDR sensor inside the virtual machine where Claude Cowork runs code on the user's computer. Anthropic stated this scope when it announced the beta on November 2, 2026. As an example, a local Cowork session in Claude Desktop on a Windows computer under an Enterprise plan falls within that scope.